**Isn't it true that Claude Code makes you choose between passing a system prompt as text and passing it as a file?**

Not since Claude Code 2.1.283. That release changed `--system-prompt` and `--append-system-prompt` so that each accepts its text form and its `-file` form together in one invocation. Order is fixed when you combine them: the text from the file is placed first, ahead of the text given directly on the command line. You can therefore keep standing instructions in a file and add a short inline piece for a particular run, knowing it will follow the file's content.